**Q: Our Java service occasionally gets an empty reply from Claude Sonnet 5.6 on harder prompts. No exception is thrown. Where do I start looking?**

Start with the stop reason. On Claude Sonnet 5.6, thinking counts toward the output limit, which is `max_tokens` in the Messages API and `maxTokens` in the Java and PHP SDKs (`MaxTokens` in C# and Go). If thinking uses up that limit, the response ends with `stop_reason: "max_tokens"` before the model has written any text. Thinking is billed as output, so those empty replies still cost money.

Have your code treat that stop reason as a cut-off response, then raise `maxTokens` to leave room for thinking plus the answer. Thinking can't be disabled on Claude Sonnet 5.6, but `low` effort makes the model think less.